**Test plan for plugin upload recovery code**

These cases exercise code that decides what to do after an upload to the Claude Plugins API fails with an unknown outcome. "Yours" means that `created_by` is an `api_actor` with your key's `api_key_id`, backed by a `release_notes` match when runs share the key or the ID is unknown.

**Create a plugin** (the code has resent the create)

| # | Response to the resend | Expected behavior |
| --- | --- | --- |
| 1 | `409 plugin_name_taken` with `details.plugin_id`; plugin is yours; `created_at` is not earlier than the first attempt | Get the plugin and go on with it |
| 2 | As 1, but created well before the first attempt | Do not use it; apply the general `plugin_name_taken` guidance |
| 3 | As 1, but another key created it | Same as 2 |
| 4 | `409 plugin_name_taken`, no `details.plugin_id` | Same as 2 |
| 5 | As 1, but the key is shared and the latest version's `release_notes` is `null` | Treat as not yours, then same as 2 |
| 6 | `429` | Handle like any failed upload: wait for `retry-after`, then send again |
| 7 | `413` | Handle like any failed upload: fix the cause |

**Create a version** (the code has listed versions newer than the `latest_version_id` recorded before the upload)

| # | Finding | Expected behavior |
| --- | --- | --- |
| 8 | One is yours | Go on with it and send no upload |
| 9 | None is yours | Upload again |
| 10 | Ownership cannot be determined | Treat as not yours, then upload again |

Cases 9 and 10 accept a known risk: if the first attempt is stored after all, two identical versions result. Cases 6 and 7 assume one request per call, so the test client sets `max_retries` to `0` (the Python SDK name).